For a film-festival scheduling tool, a developer draws each session as a tree of who worked for whom. Her code assumes that every child node is one of her helper agents, and it breaks on an entry that matches none of them.

The unexpected entry is an advisor thread. In Claude Managed Agents (beta), the advisor is a model that the primary thread consults mid-turn, and each consultation runs in its own thread, which appears in the session's thread list. Two fields identify and place it. Its `parent_thread_id` is the primary thread, so it hangs directly under the root of her tree. Its `agent` uses the advisor form and names the advisor model she configured:

```json
{ "type": "advisor", "model": "claude-opus-5-6" }
```

She can branch on the `type` inside `agent`. When it equals `"advisor"`, the node gets labeled with the `model` value, and the lookup against her subagents is skipped.